**Optional headers when listing a workspace's service accounts**

Besides its required OAuth access token with the `org:admin` scope, a Claude API request to the beta List Service Account Workspace Members endpoint (`GET /v1/organizations/workspaces/{workspace_id}/service_accounts`) may carry two more headers, neither of them mandatory. A string value such as `2026-10-21` goes in `anthropic-version`. An array of AnthropicBeta values goes in `anthropic-beta`.